**Q: If my MCP server sends a sampling request with a list of tools but sets the tool choice mode to "none", can a tool call still come back?**

The intent is that it should not. SEP-1577 (Sampling With Tools, created 2025-09-30), which added `tools` and `toolChoice` to the Model Context Protocol method `sampling/createMessage`, compared two API behaviours, with `$Foo` standing for a tool definition. In the OpenAI API, `tools: [$Foo], tool_choice: "none"` forbids any tool call. In the Anthropic API, as the SEP described it, `tools: [$Foo], tool_choice: {mode: "none"}` may still call tool `Foo`.

For the sampling `toolChoice` mode `"none"`, the proposal preferred the OpenAI behaviour. Since SEP-1577 is a Final record of the accepted design, consult the current MCP specification for the binding requirement.